Session endpoints in Claude Managed Agents take the `managed-agents-2026-04-01` beta header. This includes the request that attaches a memory store, a beta collection of text documents that persists across sessions, to a session. The `agent-memory-2026-07-22` header is meant for memory store calls themselves (outside Amazon Bedrock) and isn't the header for session endpoints. An application that sets headers explicitly therefore chooses the value by endpoint type.